Only two retry approaches work for one Claude model when a safety classifier refuses its request: the SDK's client-side fallback, which is in beta and makes another request per retry, or retry logic you write yourself. The beta server-side fallback isn't an option, and the refusal brings no fallback credit to offset a second cache write. The model with these restrictions is Claude Haiku 5.5.